A report-generation tool that needs five minutes will miss its window when Claude calls it from a script, because Claude's code gives up waiting after about 4 minutes. The sensible response is to speed up the tool and to reply the moment a result is ready. One field can mislead you here. In programmatic tool calling on the Claude API, the paused response shows a timestamp that lies beyond the point at which the call times out. That field, which is not the deadline, is `expires_at`.